An efficiency improvement of 5-7x over existing processes is one of the two headline figures in Anthropic's case study on manga localization with Claude. The company that achieved it is Orange, a small Asia Pacific manga startup that uses the Claude Platform to automate complex translation tasks and deliver English-translated digital manga to readers around the world.